**Worked example: joining an external Zoom meeting with an OBF token**

Suppose a bot built on the Zoom Meeting SDK must join an external meeting. According to the Meeting SDK bot authentication guide in the Zoom plugin (Anthropic's knowledge-work-plugins repository), such joins need an OBF or a ZAK token from February 23, 2026. This bot uses OBF (On-Behalf-Of), which links it to a user present in the meeting.

First comes the OAuth scope. The guide lists `user:read:token` for OBF. A ZAK (Zoom Access Key) token, which authenticates the bot as a Zoom user, would call for `user:read:zak` instead.

With an OAuth access token in hand, the app requests the OBF token for the meeting:

```bash
curl -X GET "https://api.zoom.us/v2/users/me/token?type=onbehalf&meeting_id={meeting_id}" \
  -H "Authorization: Bearer {access_token}"
```

The join call passes it as `obfToken`, together with the always-required JWT signature that authenticates the app to the SDK.

Timing is the remaining problem, because the authorizing user must already be in the meeting. SDK v6.6.10, which the guide dates to November 2025, introduced OBF-specific error codes, and the guide's retry function relies on one of them:

```javascript
async function joinWithRetry(joinOptions, maxRetries = 5) {
  for (let i = 0; i < maxRetries; i++) {
    try {
      await ZoomMtg.join(joinOptions);
      return; // Success
    } catch (error) {
      if (error.code === 'MEETING_FAIL_AUTHORIZED_USER_NOT_INMEETING') {
        console.log(`User not in meeting yet. Retry ${i + 1}/${maxRetries}`);
        await sleep(3000); // Wait 3 seconds
      } else {
        throw error; // Different error, don't retry
      }
    }
  }
  throw new Error('Max retries exceeded - user never joined meeting');
}
```

By default the function makes up to five attempts, waits three seconds after each absent-user failure, and rethrows any other error. Once joined, the bot is disconnected immediately if that user leaves.